**Python version, OS and CPU architecture for Claude's code execution tool? I want to reproduce its results locally.**

The code execution tool runs Python 3.11 in a Linux-based container on the x86_64 (AMD64) architecture. To mirror it on your own machine, match those three properties. A laptop with an ARM processor or a different Python release is a different environment from the one where Claude's code ran.

The container is a secure environment designed specifically for code execution, with a higher focus on Python. It isn't Python-only in how Claude works with it: Claude also runs Bash commands there and creates, views and edits files.